An antiques-auction listing writer on Claude Sonnet 5.6 condenses a seller's earlier description, and the next request fails. The developer waits an hour, sends the same body, and fails again. Suspecting length, the developer measures the conversation with `count_tokens`, which fails too.

Both errors say a thinking block is "bound to a different conversation". This is the Claude API's history-editing 400: an earlier message, the system prompt or the tool list changed after that block of model reasoning was produced. It is not retryable, and resending an identical body never clears it. Token counting has no exemption, because `count_tokens` can return the same 400.

The request itself has to change. Strip the affected thinking blocks and retry once, or resend with `thinking.block_binding.prefix_mismatch_behavior: "drop_block"` under beta `thinking-binding-controls-2026-08-01`. After that, stop condensing messages that were already sent.